**`break` on `isSessionStatusIdle()`: unconditional or not? Java tail loop, Claude Managed Agents.**

Conditional. An idle event carries a stop reason, and one reason, `requires_action`, means the session is waiting on you. Leave the loop only when that check returns false:

```java
for (var event : stream) {
    if (event.isSessionStatusIdle()) {
        if (!event.asSessionStatusIdle().stopReason().isRequiresAction()) break;
    }
}
```

When `isRequiresAction()` is true, stay on the stream. The answer to a paused tool call is given at that call's own event, such as an `isAgentToolUse()` or `isAgentMcpToolUse()` event whose evaluated permission is `ask`, and not in the idle branch. `stream` is the result of `client.beta().sessions().events().streamStreaming(session.id())`, and looping over it directly works from Java SDK 3.3.0 on.